**Does `multi_file_format=zip` always give me a ZIP?**

*Question:* My Compliance API script always sends `multi_file_format=zip` and unzips every response. That parameter guarantees an archive, right?

*Answer:* Only for Claude Docs and Claude Sheets. For any other Artifact, the Download Code Artifact Content endpoint (`GET /v1/compliance/apps/code/artifacts/{artifact_id}/content`) serves the latest version. When that version has more than one file, the parameter gets you a ZIP archive of its files plus an index, `files.json`. Otherwise the version can still arrive as a single file.

Before unzipping, check whether the file name in the `Content-Disposition` header ends in `.zip`. An archive is named `{artifact_id}.zip`, and a single file is named `{artifact_id}.txt` whatever its content is. Treat an archive of a version's files as incomplete if it cannot be opened or lacks `files.json` in its top-level folder.